Marcus added a hard cutoff to his IT helpdesk agent on the Claude API, and employees now sometimes get nothing back. A colleague suggests dropping the cutoff and just telling the model to hurry, but Marcus remembers a request that once hung without returning.

Each fix covers half the problem. His cutoff is a stop, a limit enforced from outside the model by code or by the API, and a stop alone cuts the task off with no answer. The colleague's idea points toward a signal, a count the model can see and pace itself to, and a signal alone won't help if a call stalls.

Marcus should use both. With the pair in place, the model sees the limit coming and answers before the stop has to act. For a limit in seconds, that means a timeout in his code plus an elapsed-time clock shown to the model.